**A tool that passes for ZDR and fails for HIPAA**

Can a Claude API feature qualify for zero data retention (ZDR) and still be off limits for protected health information (PHI)? It can. In that case the request goes through under a ZDR arrangement, yet the HIPAA Implementation Guide lists the feature as not covered, and PHI must not be sent to it. The web fetch tool is an example, marked "Yes" for ZDR and "No" for HIPAA in the eligibility tables.